**Capturing a Zoom meeting's raw audio on Linux**

To receive raw audio from a Zoom meeting in a C++ program using the Zoom Meeting SDK for Linux, join the meeting first and subscribe afterwards. According to the Zoom plugin's Linux Meeting SDK guide, two pieces are needed, along with an include of `rawdata/rawdata_audio_helper_interface.h`. One is a delegate, your own class derived from `IZoomSDKAudioRawDataDelegate`, which the guide names `ZoomSDKAudioRawData`. The other is an `IZoomSDKAudioRawDataHelper*`, whose `subscribe` method takes the delegate and which comes from `GetAudioRawdataHelper()`.

```cpp
#include "rawdata/rawdata_audio_helper_interface.h"

class ZoomSDKAudioRawData : public IZoomSDKAudioRawDataDelegate {
public:
    void onMixedAudioRawDataReceived(AudioRawData* data) override {}
    void onOneWayAudioRawDataReceived(AudioRawData* data, uint32_t node_id) override {}
};

// Subscribe after joining
IZoomSDKAudioRawDataHelper* audioHelper = GetAudioRawdataHelper();
audioHelper->subscribe(new ZoomSDKAudioRawData());
```